Customer-managed encryption keys (CMEK) on Claude Platform leave three general categories of data under Anthropic's key. The first is existing data written before the customer's key takes effect. The second is data that isn't at rest. The third is data with a TTL (time to live) shorter than 24 hours. Cache is an example of the non-resting or short-lived data outside the customer's key.